**From tool call stage to stream event**

A tool call streamed through the Claude Agent SDK (Python or TypeScript, partial messages on) passes through three stages, each with a matching raw event. For the beginning of the call, listen for `content_block_start`. For input arriving in pieces, listen for `content_block_delta` and check that the delta's type is `input_json_delta`, since text chunks use the same event with `text_delta`. For completion of the call, listen for `content_block_stop`, which a tool call's block won't receive when the stream is cut while it's open.